# Monitoring note: why `state: enabled` proves little during key trouble

A dashboard that watches only the `state` field of organization webhook endpoints (Claude API beta, header `webhooks-2026-10-07`) misses one failure mode. It arises when the default workspace, where Anthropic stores the endpoints, uses a customer-managed encryption key. That key protects an endpoint's `name`, `description` and signing secret, though not fields like `url`.

**What `state` can't show.** Endpoints remain enabled while Anthropic is unable to use the key. Meanwhile, every endpoint with even one value under the key has failing deliveries across all event types, including the encryption key events you might rely on as an alarm.

**What no field shows.** Nothing on an endpoint tells you which key protects a value. Endpoints that predate the key taking effect keep each value under Anthropic's key until a request encrypts it, by an update or a secret replacement. A monitor can't read dependency from the API.

**A better probe.** Schedule a list request with the Python SDK and alert when it fails:

```python
client = anthropic.Anthropic()

for endpoint in client.beta.organization.webhooks.list():
    print(endpoint.id, endpoint.state)
```

Listing fails for all endpoints if any one depends on the unusable key, usually with a `500`. Get and delete requests fail only for dependent endpoints, so fetching a single older endpoint may give false comfort. Create, update and replace-secret requests usually fail for all endpoints.

**When the alert clears.** Deliveries resume once Anthropic can use the key, with nothing to re-enable. Events from the gap were dropped and won't arrive late. Trigger a catch-up by checking the resources behind your events directly, for example by listing your keys and validating each one.